**Q: We have a deploy runbook that I'd love Claude Code to follow the same way each time. A teammate mentioned skills, but I assumed those only run if you remember to call them.**

A skill is the right fit, and calling it yourself is only one of the ways it runs. In Claude Code, a skill is a packaged set of instructions and helper files that teaches Claude a specific workflow. Following a deploy runbook is one example, and generating a PDF report or scaffolding a component are others.

You can invoke a skill with /, just as you would a built-in command. Skills can also load automatically when they are relevant. Run `/skills` to list the ones available in your current session.